**claude.ai/admin-settings/data-privacy-controls**

https://claude.ai/admin-settings/data-privacy-controls opens the Data and privacy page, found under **Organization settings** in claude.ai. Claude Enterprise organizations use it to get the compartment ID for an AWS KMS key policy, the identifier that goes in the policy's compartment condition. Such an organization has just one compartment ID. It is copied from the organization's key, which appears in the page's **Encryption keys** section.